**Q: My mental model is that a pending approval freezes the whole session, like a breakpoint in a debugger. Is that right for async tools in Claude Managed Agents?**

**A:** No, the breakpoint comparison is too broad. In a Managed Agents session with async tools (beta, header `managed-agents-2026-04-01`), where the agent calls tools from scripts, an approval holds one call. Three things can carry on while that call waits: the agent itself, the agent's other scripts, and the other calls in the same script. Only code that needs the held call's result has to wait. The server can delay a call, so continued progress is possible rather than guaranteed. Design your approval flow on the assumption that the rest of the session is still active.